**Checking which Claude features HIPAA configuration covers**

To learn whether a given Claude feature is covered under HIPAA configuration, Anthropic points customers to lists kept in the Help Center and in the API docs. The check matters because, in the words of the Claude changelog, "Not every feature is covered." This warning comes with the self-serve HIPAA configuration flow, which eligible admins can use in both Claude Enterprise and the Claude Platform (API).